Yuki, who runs a small online ceramics shop, wanted Claude to write answers to customer emails but insisted on pressing send herself. She also did not want her calendar touched.

The permissions of the Spark plugin, listed in the Claude marketplace, separate exactly these things. Write access covers drafting, triage and contact management. Send access covers sending drafts and managing calendar events. Both are available only where the user has enabled them. By enabling write access and leaving send access off for her shop account in Spark Desktop > Settings > AI Agents, Yuki gets drafted replies and a sorted inbox, while sending and calendar changes stay out of Claude's reach on that account.